Third-party licenses and other restrictions tied to any part of a claude-tag-plugins Contribution, such as related patents and trademarks, are to be described in complete detail in the submission whenever the Contributor is personally aware of them. Contributors also represent that each Contribution is their original creation, while work submitted on behalf of others falls under section 7. These representations to Anthropic make up Section 5, Original Creation, of the Individual Contributor License Agreement v2.2.